**Q: Every US state is at-will, so the hiring-review skill treats them all the same, correct?**

No. The hiring-review skill in Anthropic's employment-legal plugin says at-will employment, where either party can end the relationship without cause or notice subject to statutory exceptions, is the default in most US states, and it lists Montana separately as not at-will. According to the skill, Montana's Wrongful Discharge from Employment Act requires cause for termination once probation is over. The skill bases its review on where the person will work, not where headquarters is, so the Montana entry is the relevant one for a hire working in Montana even if the company is based in an at-will state.